"We focus on creating healthy and safe AI interactions that drive meaningful value," a senior product manager at a K-12 AI company told Anthropic at the close of an interview about student safety moderation. Just before that, he had said the two companies hold similar values and methodologies when it comes to advancing AI and its impact on people. The speaker was Keanon O'Keefe, who works on AI Trust, Safety, and Quality at MagicSchool.